Late on a Friday, a release engineer types "prdo" instead of "prod" into the team's deployment shortcut. Its author, Kwame, wants only three destinations accepted and a clear message for anything else.

Anthropic's plugin-dev plugin shows an input validation example for Claude Code plugin commands in its command-development reference, plugin-features-reference.md:

```markdown
---
description: Deploy to environment with validation
argument-hint: [environment]
---

Validate environment: !`echo "$1" | grep -E "^(dev|staging|prod)$" || echo "INVALID"`

$IF($1 in [dev, staging, prod],
  Deploy to $1 environment using validated configuration,
  ERROR: Invalid environment '$1'. Must be one of: dev, staging, prod
)
```

`$1` is the first argument, and the `` !` `` syntax runs the line in bash. The `grep -E` pattern passes only an exact match on `dev`, `staging` or `prod`, and any other value prints `INVALID`. The example's `$IF` block in the prompt then either deploys or reports the invalid environment together with the allowed values.